**A click in a diagram opens a web page**

A project coordinator clicks a box in a flowchart that Claude made, and a website opens with no confirmation. He remembers being asked before an upgrade and reports the change to the help desk.

This is how drawings behave in Claude Desktop on third-party (3P) 19.28495.1 or later. When the user clicks in a drawing, the drawing can open a web link without asking, and the link's address can carry text from the conversation to that site. The app still asks first if there was no click, and for some links, such as an address of about 150 characters or more. Before version 19.28495.1, it asks about every link in a drawing, except in a project chat.

An administrator who doesn't want this behavior can turn drawings off by adding `mcp__visualize__show_widget` to `disabledBuiltinTools` in managed configuration.